**Q: My support bot answers from our help articles through the Claude API, and customers keep asking "where did that come from?" Can I show them?**

You can, with citations on search results. When your app sends each matching article as a search result block with citations enabled, Claude's answer comes with the title and source of each article it used. If you set the source to the article's web address, the app can place a link beside the relevant sentence. For example, next to "You can start a return from the Orders page," a store's app can link to the article "How to return an item." Customers can follow that link to read more or to double-check the answer.